**A prompt appeared even though edits are auto-approved**

You switched Claude Code to stop asking about edits, yet it paused for permission. Look at what the action touches. Is the path beyond both the working directory and `additionalDirectories`? Is it a write to a protected path, or a removal by `rm` or `rmdir` that Claude Code recognizes as hitting a critical path? Is it a Bash command that belongs neither to the built-in read-only set nor to `mkdir`, `touch`, `rm`, `rmdir`, `mv`, `cp`, and `sed`? Each of these can prompt in a local `acceptEdits` session.